**How stable is the Anthropic Terraform provider's schema? I'm about to build a lot of modules on it.** *I'd rather learn now than after fifty resources.*

Expect some change, for two separate reasons. First, the provider generally follows Semantic Versioning 2.0.0 conventions, but some backward-incompatible changes can arrive in a minor version, so an unchanged major number isn't a guarantee. Second, the provider is in beta, and resource types and their arguments can change in ways that require you to update your configuration.

The practical safeguard is to commit your Terraform lock file. With it in version control, you choose when to take a new release, and you can set aside time for any module edits that the release requires.